Sharing can break after users upgrade a Zoom Windows Meeting SDK app from an older version. The Zoom plugin's deployment guide attributes this to CPT components from the old package remaining registered. Timing matters for the remedy, which has to happen ahead of installing the new version and needs administrator privileges. That remedy is to run `cptinstall.exe -uninstall`.